**Code review: a Python client for Claude in Microsoft Foundry**

A teammate created a Claude Opus 5.6 deployment named `my-claude-deployment` in the Foundry resource `example-resource`, then submitted this code using the Anthropic Python SDK:

```python
from anthropic import AnthropicFoundry

client = AnthropicFoundry(
    api_key="key-pasted-from-portal",
    resource="example-resource",
    base_url="https://example-resource.services.ai.azure.com/anthropic/",
)

message = client.messages.create(
    model="claude-opus-5-6",
    max_tokens=1024,
    messages=[{"role": "user", "content": "Hello!"}],
)
```

**Comment 1: the key is in the file.** Whoever holds this key can send requests to Claude through our Foundry resource. It must never be committed to version control or shared publicly. Read it from `ANTHROPIC_FOUNDRY_API_KEY`.

**Comment 2: both `resource` and `base_url` are set.** These parameters exclude each other. Keep one. Given only the resource name, the SDK builds `https://{resource}.services.ai.azure.com/anthropic/` itself.

**Comment 3: `model` holds the model ID.** On Foundry this parameter takes the deployment name. The name defaults to the model ID, but ours was customized, so the custom name belongs here. Renaming the deployment is not an option, since the name is fixed at creation.

The revised version:

```python
import os
from anthropic import AnthropicFoundry

client = AnthropicFoundry(
    api_key=os.environ.get("ANTHROPIC_FOUNDRY_API_KEY"),
    resource="example-resource",
)

message = client.messages.create(
    model="my-claude-deployment",
    max_tokens=1024,
    messages=[{"role": "user", "content": "Hello!"}],
)
print(message.content)
```